**Q: Overriding the model with `claude-sonnet-5-5` on a Bedrock Managed Agents session gives me a 400. What should I send?**

Amazon Bedrock needs an inference profile ID, such as `us.anthropic.claude-sonnet-5-5`. In a create-session request for Claude Managed Agents on Amazon Bedrock (beta API), send it in the `model` override as a string, or as `id` in an object:

```json
{
  "agent": {
    "type": "agent_with_overrides",
    "id": "<agent ID>",
    "model": "us.anthropic.claude-sonnet-5-5"
  },
  "environment_id": "<sandbox ARN>"
}
```

The prefix, such as `us.`, `eu.` or `global.`, decides where the model runs. Three forms are refused with a 400 error: a Claude model name (`claude-sonnet-5-5`), an ID with no geography prefix (`anthropic.claude-sonnet-5-5`), and an inference profile ARN. Omit `model` to use the agent's own model.